**Q: My comps spreadsheet has to fit the way my team reads it. How should I word the request to Claude?**

Put two things in the same prompt: the name of the skill and the shape of the output. For the comps analysis Skill in Claude for Financial Services (research preview, access by waitlist), a good prompt looks like this:

```
Build a comps analysis for [company] with five public peers. Include valuation multiples and operating metrics for each peer, and a short write-up of the peer selection rationale. Please use the comps analysis skill.
```

The first two sentences fix the peer count, the contents, and the write-up. The last sentence guarantees that Claude uses the Skill. Deciding what good output looks like beforehand gives you a bar to evaluate the result against.